Sequential steps are the instruction format to use with Claude when the order of steps matters or when every step has to be completed. Write them as a numbered list or as bullet points. A prompt for a file cleanup job might read:

```text
1. List the files in the folder.
2. Group the duplicates.
3. Report which copy to keep.
```

This advice is part of Anthropic's "Be clear and direct" principle for current Claude models, including Claude 4.6 and later models and Claude Haiku 4.5.